An inquiry sitting unscored for a week is the kind that joins the unbid book, the requests a plant never quotes, and most RFQs (requests for quotation) come in with at least one gap. Scoring therefore goes ahead at once on the known facts. Until the customer's answers arrive, the result is marked provisional and lists which open questions would alter it, telling the estimator which answer to chase. This is how the Claude for Manufacturing `customer-inquiry-intake` skill handles its bid/no-bid recommendation.